**Worked example: one week of Claude Fable on a Max plan**

On a Claude Max plan, Claude Fable 5.2, Fable 5.1, and Fable 5 are included, and up to 50% of the weekly usage limits can be spent on them at no extra cost. The same rule covers Ultra plans, premium seats on Team plans, and premium seats on seat-based Enterprise plans. The percentages below are shares of one weekly limit.

*Week one.* Priya does most of her work with Fable 5.1, moving between Claude Code and Claude Desktop. Fable models use up the weekly limits faster than other Claude models, and by Thursday her Fable usage has reached 50%. She has also spent 10% on other models. Because Fable usage draws from the regular weekly limit, she has used 60% in total and has 40% left.

She now has two ways to continue. She can keep using Fable models and pay with usage credits, which cover usage beyond what the plan includes, or she can switch to another Claude model and work within the remaining 40%. The rule works the same way across Claude on the web, Claude Mobile, Claude Desktop, Claude Cowork, and Claude Code.

*Week two.* Priya spends 70% of her weekly limit on other Claude models first. She doesn't have a separate 50% waiting for Fable, because the 50% figure is a cap inside the weekly limit and adds nothing to it. All models draw on the same limits, total use can never exceed the weekly limit, and only 30% remains.

Her usage settings let her track both Fable usage and usage of other models during the week.